**Q: Copied `weather-server-typescript` from quickstart-resources. Can I publish it as is?**

Not yet. Before taking this sample Model Context Protocol server through npm and the MCP Registry (currently in preview), edit its `package.json` to reflect your own information. The sample arrives with the name `mcp-quickstart-ts`, version `1.0.0` and an empty description. Change `name`, `version` and `description`, and add a `repository` object. The edited fields look like this, with `my-username` standing in for your own username:

```json
{
  "name": "@my-username/mcp-weather-server",
  "version": "1.0.1",
  "repository": {
    "type": "git",
    "url": "https://github.com/my-username/mcp-weather-server.git"
  },
  "description": "An MCP server for weather information."
}
```

Leave the other fields, such as `main`, `license` and `devDependencies`, in place.